Priya handles marketing for a small furniture shop online. A colleague mentions a Claude add-on that checks how websites show up in AI answers, and before installing anything she wants to know who built it and whether Anthropic has confirmed who the developer is.

The add-on is "AEO Skills: AI Visibility Audit and Reports", a plugin in the Claude marketplace made by Atlan. AEO stands for answer engine optimization. Its listing shows the Verified developer tier, which means the plugin comes from a developer whose identity Anthropic has verified. Priya can find it under three marketplace categories: Marketing, APIs and Websites. The listing page, at claude.com/marketplace/plugins/aeo-skills-ai-visibility-audit-and-reports, has an "Add to Claude" button for installing it.